Hoping her plugin would look official in her company's catalog, Beatriz, a freelance developer, gave it a name that sounds like something Anthropic would publish. The check she runs before delivery rejects it.

Claude Code keeps a set of reserved names for plugins. When the `name` in a plugin's manifest is one of them, `claude plugin validate` prints:

```text
Plugin name "<name>" is reserved: it passes as one of Anthropic's own
```

The fix is to rename the plugin for what it does. Beatriz's plugin formats invoices, so a name describing invoice formatting fits. She changes the `name` in `.claude-plugin/plugin.json`, runs `claude plugin validate <path>` again, and keeps going after each fix until the command prints no errors.